# How to route Claude Desktop on 3P to Azure AI Foundry through a gateway

These steps configure Claude Desktop on 3P (third-party) for an organization that runs its own gateway or proxy in front of Azure AI Foundry and signs users in with Microsoft Entra ID. All four keys are strings.

1. **Name the resource.** Set `inferenceFoundryResource` ("Azure AI Foundry resource name," since version 1.2581.0). The app uses this name to construct the endpoint URL. The key stays required when a gateway is in use, and it should name the resource behind that gateway.

2. **Set the gateway address.** Put the full base URL, path included, in `inferenceFoundryBaseUrl` ("Azure AI Foundry base URL," since version 2.110.0). It replaces `https://RESOURCE.services.ai.azure.com/anthropic`. The right value is the one you would give Claude Code as `ANTHROPIC_FOUNDRY_BASE_URL`.

3. **Confirm that you run the gateway.** Requests to this URL carry the credential that the app would send to Foundry, which is the user's Entra ID token, the API key or the helper script's output. Point the key only at a gateway or proxy that your organization operates.

4. **Identify the tenant.** Set `inferenceFoundryTenantId` ("Entra ID tenant ID," since version 1.9255.0) to the directory (tenant) ID of the Entra ID app registration that has the Cognitive Services scope.

5. **Identify the app.** Set `inferenceFoundryClientId` ("Entra ID client ID," since version 1.9255.0) to that registration's application (client) ID. If users sign in by device code, the registration must allow public client flows.

When a bootstrap server supplies these keys instead of an MDM profile, the local configuration file or the Enterprise Admin Console, all four fall under the "Consent required" label, and the base URL is also origin-pinned to `bootstrapUrl` unless `bootstrapOidc` is set.